**Q: Claude Code now prints a warning at launch about my permission rule `Bash(PORT=* npm run dev)`. I haven't touched that rule in months. What set it off?**

The rule is the same, but the check is new. Claude Code 2.1.323 (November 12, 2026) added a start-up warning for Bash allow rules, the permission rules that allow matching shell commands, when they have a `*` in a variable's value. Your rule is exactly that pattern:

```text
Bash(PORT=* npm run dev)
```

Here the `*` stands in the value of the `PORT` variable, and that placement is what triggers the warning. Updating to 2.1.323 or later explains why it appeared. Look through your other Bash allow rules for a `*` in a variable's value, since those qualify too.